The debugging panel in Rafael's inventory agent crashes with a JSON parse error whenever a response is cut off in the middle of a tool call. His code assumes the half-written arguments are well formed.

He is reading `incomplete_content` in a beta Messages API response (`POST /v1/messages`), the array holding a block that was left out of `content` because the response stopped first. Its items have one of five types:

- `incomplete_text`, with `text` and `citations`
- `incomplete_thinking`, with `thinking`
- `incomplete_tool_use`
- `incomplete_server_tool_use`
- `incomplete_mcp_tool_use`, which adds `server_name`

The three tool-use types carry `name`, `tool_use_id` and `partial_json`. That last field is a string with the input so far, which can be empty and can be invalid JSON. Rafael branches on `type`, prints `partial_json` as raw text, and never sends any of these items back in a request.